For managing Dataproc clusters and jobs from Claude, the Claude marketplace on claude.com lists a dedicated plugin. Under the heading "What's included," its entry shows a single item, a connector labelled "Runs on your computer," meaning the user's own machine is where it operates. Both the connector and the plugin that contains it are called Dataproc.